**`manifestSha256` in the Claude Desktop marketplace config: what is it, and is it mandatory?**

It pins the manifest of a `url` marketplace, which is a plugin marketplace that Claude Desktop fetches as a hosted `marketplace.json` over HTTPS. Claude Desktop v1.32352.0 (2026-08-17) added `allowedPluginMarketplaces[].manifestSha256` as a string subfield, then in beta. Its value is the SHA-256 digest of the exact `marketplace.json` that the marketplace may serve.

The field is required when the entry's `installationPreference` is `auto_install` or `required`. Once a digest is set, a served manifest with any other digest is refused. That means an edited `marketplace.json` is refused until you put its new SHA-256 into the configuration, so update the file and the digest together.